A librarian named Owen maintains a small server that points an AI application to openly published style guides. Anyone can load these pages from the internet, and the application that connects to his server can download them without help.

This is the case that the `https://` URI scheme covers in the Model Context Protocol (MCP), specification version 2026-07-28. A resource is a piece of data that an MCP server shares with a client, and an `https://` URI represents a resource available on the web. Servers SHOULD use the scheme only when the client is able to fetch and load the resource directly from the web by itself, with no need to read it through the MCP server.

Owen's guides meet that condition, so he lists one like this:

```json
{
  "uri": "https://example.com/style-guide.html",
  "name": "style-guide.html",
  "mimeType": "text/html"
}
```

A guide that clients could reach only through his server should get a different scheme.